# Finding revoked org service keys in the Compliance API

To see which org service keys have been revoked, query the Compliance API activity feed and filter on the type that logs revocations, `service_key_revoked`:

```
GET /v1/compliance/activities?activity_types[]=service_key_revoked
```

Each returned activity identifies the key by its tagged ID in `service_key_id` and also gives a `service_name`. Both strings are required here, whereas `service_key_id` is optional and nullable on the `service_key_created` activity for a new key.